**Q: I'm writing an overview for my team. Which skills ship in the claude-tag-oncall plugin, and what is each one for?**

Six named skills make up claude-tag-oncall, Anthropic's oncall plugin for @Claude in Slack:

- `oncall-init` handles oncall setup for a team.
- `incident-init` handles setup in a new incident channel.
- `incident-investigate` investigates alerts and incidents.
- `incident-sitrep` posts status updates, called situation reports, during a live incident.
- `incident-postmortem` writes the postmortem once the incident is over.
- `oncall-handoff` runs the handoff at rotation change.

Alerts monitoring and ticket triage are also things the plugin does, but they have no skill name of their own. Both are part of `incident-investigate`.